Working group sponsorship of a Model Context Protocol (MCP) Specification Enhancement Proposal (SEP) is obtained in four steps:

1. Check whether the idea fits the current focus on the roadmap.
2. Bring it to the working group that covers the area, in its Discord channel or at a meeting.
3. Reach consensus there, then draft a SEP the group wants to sponsor. Read the design principles, try the idea as an extension first where its shape allows, and build a prototype that meets the Prototype Requirements.
4. The working group brings the SEP to the Core Maintainers for review.